On the build network that Rafael maintains, only the outbound proxy can look up external hostnames. He has been adding hostnames to each machine by hand so that Claude Code can connect.

Claude Code has an opt-in for environments where the proxy should handle hostname resolution. Setting `CLAUDE_CODE_PROXY_RESOLVES_HOSTS` to `1` allows the proxy to perform DNS resolution instead of the caller:

```bash
export CLAUDE_CODE_PROXY_RESOLVES_HOSTS="1"
claude
```

Where the variable goes matters in one case. A platform that embeds Claude Code and manages its model provider routing sets `CLAUDE_CODE_PROVIDER_MANAGED_BY_HOST`. When that variable is set, `CLAUDE_CODE_PROXY_RESOLVES_HOSTS` has to be in the environment of the process that starts Claude Code. If Rafael's machines run Claude Code under such a host, that launching process is the place to set it.